Preparing a multi-turn conversation for a second model, after a Claude batch returned it with the stop reason `refusal`, involves one check and one thing that can be left alone. The check covers the request's settings, which have to suit the model receiving the retry. What can be left untouched in the history is any thinking blocks.